A QA analyst has Claude Code write status notes into her project folder through PowerShell. Most notes save silently, but this one triggers a permission prompt:

```powershell
Set-Content .\notes.txt "It's done"
```

Her session is in Claude Code's `acceptEdits` permission mode with the PowerShell tool enabled, which normally auto-approves `Set-Content` on in-scope paths. The apostrophe is the cause. When a positional argument (one passed without a parameter name) contains a quote character, Claude Code prompts even for an in-scope path. It can't statically validate an argument whose quoted and unquoted readings differ.

The fix is to pass the content through a named parameter such as `-Value`:

```powershell
Set-Content .\notes.txt -Value "It's done"
```

She can ask Claude to write its notes in that form to avoid the prompt.